**Q: When counting entities across a join, I should use a distinct count on the ID rather than counting rows, right?**

Yes, and the `/validate-data` skill from the data plugin in Anthropic's knowledge-work-plugins repository gives that same advice. It says to use `COUNT(DISTINCT a.id)` instead of `COUNT(*)` when counting entities through joins, where `a` is the alias of the table holding the entities. The reason is join explosion, the pitfall in which a many-to-many join silently multiplies rows and so inflates counts and sums. The skill pairs the distinct count with a habit: always check row counts after joins, and if they increase, investigate whether the relationship is really 1:1 or 1:many.